Teamwork Graph is Atlassian's connected map of the billions of objects that span a customer's apps. According to Anthropic's case study on Atlassian, it is built to solve the problem of context. Of the two problems Atlassian wants to keep solving for its customers, workflows and context, the case study calls context the more durable one.